**Q: Which tools does Claude get from Learning Commons?**

Three. The Claude marketplace listing for Learning Commons, a plugin covering K-12 standards, skills, and learning progressions, names these tools:

- `find_learning_components_from_standard`
- `find_standards_progression_from_standard`
- `find_standard_statement`

The names line up with what the listing says the plugin is for: aligning with the academic standards of all 50 states, breaking standards into granular learning components, and tracing learning progressions. Going by the names, the first tool starts from a standard and finds its learning components, the second starts from a standard and finds its progression, and the third finds a standard's statement.